**Once PwC had Claude Code analyzing legacy code, what did Ussama Baggili apply it to next?**

Proposals and offerings. Ussama Baggili, the PwC partner who leads the firm's legacy and mainframe modernization practice, told Anthropic that his legacy code analysis work with Claude Code led him to see other use cases. He framed it as a question: "If it can do this, can it also produce all this daunting work that we don't care to do?" He and his team then began systemizing PwC's proposals and offerings using Claude skills and Claude plugins, which let them package that material into a systemized way of working.